**Q: Upgraded my SDK twice and there's still nothing for pausing agents. How is this done on self-hosted Claude Managed Agents?**

With plain HTTP. Neither the SDK nor the `ant` CLI has a pause method, so you send a `POST` to `/v1/agents/{agent_id}/pause` on your own server, the address in `$ANTHROPIC_BASE_URL`. Put the server API key in `x-api-key` and include the version and beta headers:

```bash
curl "$ANTHROPIC_BASE_URL/v1/agents/agent_local_011CYm1BLqPXpQRk5khsSXrs/pause" \
  -sS \
  --fail-with-body \
  -X POST \
  -H "x-api-key: $ANTHROPIC_API_KEY" \
  -H "anthropic-version: 2026-10-21" \
  -H "anthropic-beta: managed-agents-2026-04-01"
```

Swap in your agent's ID. Know the cost before you run it: the request ends the sandboxes of the agent's sessions, including idle sessions, and files they held outside a `/workspace` volume don't return when you unpause.